A solo maintainer dislikes opening four small files to review one test of his Claude Code plugin. He wants the question and its checks side by side in one place.

`claude plugin eval` (Claude Code v2.1.269 or later) lets a whole case live in `case.yaml`, with no `prompt.md`. The prompt goes in `execution.prompt`. The graders, pass/fail checks on what Claude produced, go in a `graders` list. Each entry has a `name` plus the same keys that a `graders/*.md` file takes in frontmatter.

```yaml
schema_version: "1.1"
name: changelog-entry
execution:
  prompt: Write a changelog entry for the new export button.
graders:
  - name: mentions-export
    type: regex
    pattern: export
    flags: i
  - name: user-facing
    type: llm
    criteria: The entry describes the benefit to users in one sentence.
```

An `llm` grader, scored by a judge model, takes its rubric in `criteria` here.